Seven resource paths besides pages accept attached JSON in the Confluence Cloud v2 API: `/blogposts/`, `/comments/`, `/attachments/`, `/spaces/`, `/custom-content/`, `/whiteboards/` and `/databases/`. Footer comments and inline comments are both served by the one `/comments/` path. Each follows the pattern set by pages, where `/api/v2/pages/{id}/properties` lists and creates entries and `/api/v2/pages/{id}/properties/{propId}` handles a single one. The confluence-api skill in Anthropic's claude-tag-plugins repository documents these as the content properties endpoints.